"If the commands run on our machines, who hands the output back to the agent?" An astronomy lab's developer asks this while designing an agent that processes telescope images stored on the lab's own cluster.

In Claude Managed Agents (beta, header `managed-agents-2026-04-01`), this setup is a session with a `self_hosted` environment. There, your integration is responsible for providing the results of `agent_toolset`, the prebuilt agent tools such as bash and file operations. The event that delivers them is `user.tool_result`.

The lab doesn't have to write that plumbing by hand, because the SDK helpers and the CLI send these results automatically. An integration that uses neither has to send them itself.

The event applies only to sessions with `self_hosted` environments. It is also distinct from `user.custom_tool_result`, which answers a call to a custom tool that you defined.